A museum's exhibit-guide project is weighing Claude Models on Google Cloud (Google managed) against Microsoft Foundry (hosted on Anthropic). The guide needs fresh instructions each time a visitor enters a new gallery, and the design draft sends them as a Managed Agents `system.message` event.

The draft needs revising. Both platforms list mid-conversation system messages for the Messages API only, not for Managed Agents. The guide should append a `{"role": "system"}` message to `messages` after the visitor's turn.

Model choice does not separate the two platforms, because they share one list of 13: Claude Fable 5.2, Claude Mythos 5.2, Claude Fable 5.1, Claude Mythos 5.1, Claude Fable 5, Claude Mythos 5, Claude Opus 5.6, Claude Opus 5.5, Claude Opus 5, Claude Opus 4.8, Claude Sonnet 5.6, Claude Sonnet 5.5 and Claude Haiku 5.5.